**The getting-started checklist in Claude Academy's human-agent teams course**

Claude Academy's course "Building effective human-agent teams" includes a short getting-started checklist that covers a team's first two weeks of working with an AI agent. Its guiding advice is "Start soon, but start small." The items run from choosing a small group and one agent, through writing a roster and a north star goal, to giving the agent one visible job and holding a weekly retro.